For datasets that are accessed often in Databricks SQL, the advice is `CACHE TABLE`; for queries that are heavy on compute, it is the Photon engine. General query performance is addressed with `OPTIMIZE` and `ZORDER`, both from Delta Lake. When choosing how to partition, the recommendation is date columns of low cardinality, that is, with few distinct values. These four recommendations make up the Databricks SQL performance tips of `sql-queries`, a skill in Anthropic's data plugin in the knowledge-work-plugins GitHub repository.